A platform administrator, Leila, fixed the model versions for forty developers who use Claude Code on Amazon Bedrock. One office now reports `The provided model identifier is invalid`, and people there are trying IDs from memory.

The error means Amazon Bedrock doesn't recognize the model ID in that region, and the rejected ID appears in parentheses in the message. Leila replaces the guessing with two steps:

1. In a shell, she lists the IDs the region offers. The command needs the `bedrock:ListInferenceProfiles` permission.

```bash
aws bedrock list-inference-profiles --region your-region
```

2. She replaces the invalid ID with one from the list. The change goes wherever the model is set, or in the pinned model variables, which hold the model versions chosen for a rollout.

Because Leila pinned the versions for her team, she looks for the rejected ID in those variables first.